Help text in a Claude Desktop configuration template carries details that a setting's display name does not. A template, which lists manageable settings without values, shows each setting under a display name. In the ADMX (Group Policy) template, the help text gives the setting's key. Help text also states when a setting applies in one mode only, standard or third-party inference, and when setting it opens Claude Desktop in third-party mode.